**Two questions better answered outside a Claude Tag audit**

"Do our Slack channels still match the configuration we maintain?" points to syncing Claude Tag settings from version control. "Which person changed this setting?" points to Claude Tag Activity Feed events. Both fit those questions better than a settings audit, whose purpose is to show the values in effect for a channel and their origin. The audit runs on the Claude Tag API, a beta feature restricted to Claude Enterprise organizations.